**Our setup already made an encryption key for the EFS bucket. To keep things tidy, I'd like to attach that same key to the Claude workspace. Fine?**

Pick another key. With Enterprise Frontier Safeguards (EFS, beta) customer-owned storage, your Google Cloud Storage bucket holds the workspace's Sealed Safety Data and has its own encryption key. A customer-managed key that you attach to the workspace should be a different key from the bucket's.

Get the choice right the first time, because attaching a customer-managed key to a workspace is permanent. Check which key you're pointing at before you attach it, and make sure that it isn't the one created for the bucket.